Nobody has launched the test command for a sailing club's weather-briefing bot since spring. The bot runs on Claude, and the member who maintains it wants to start a series of prompt changes without knowing whether the command still works or what it writes.

Before the first round, the `/claude-api hillclimb` flow runs the eval a single time. Hill-climbing is the cycle of running a fixed eval, reading failures and changing the app, and this trial run serves two purposes: it confirms that the eval works, and it shows the shape of the output.

A recent results file can take the place of the trial run when one is handy. The club's spring file is old, so one fresh run is the better choice. Each case in the output should carry its transcript, `model`, `usage` and grade dict.